The Yelp plugin for Claude lets a user search for any local business need and view results powered by Yelp. According to the plugin's listing in the Claude marketplace, a business result features Yelp photos, ratings, reviews, business information, service professional response times "and more". After looking through those results, the user can connect with the local businesses that meet the need.